"When did this chat go wrong, and how much did it forget?" The support lead for a 3D-printing troubleshooter on Claude Fable 5.2 asks that about individual sessions, and the developer has only raw per-request logs.

A replay with `drop_block_probe.py` answers per conversation. The script tests preserved thinking, the Claude API check that drops or rejects a `thinking` block once the history before it has changed:

```text
python3 shared/preserved-thinking-migration/drop_block_probe.py captures/ --yes --json probe.json
```

Each conversation's summary gives `first_break_turn`, `distinct_dropped_blocks` and the patterns seen. `first_break_turn` answers the first question. `distinct_dropped_blocks` answers the second: it is the number of turns of reasoning that the conversation lost. Every replayed request is billed, and the capture should be replayed with a key from the organization that recorded it.